# Test Plan: Reconnect Logic for a C# Managed Agents Client

Each case below describes a state that a client of Claude Managed Agents (beta, C# SDK) can meet after losing its event stream, with the behavior to assert. A custom tool is one that the client's own code runs, and the call store is the client's record of custom tool calls, kept in storage that outlives the process.

**Case 1: the stream stalls.** Simulate `TaskCanceledException` mid-turn. Assert that a new stream is opened with `WithRawResponse.StreamStreaming(session.ID)` and that no second `user.message` is sent.

**Case 2: the session is `terminated`.** Assert that the client stops without reading the new stream, which would deliver nothing to end the loop.

**Case 3: the turn finished while disconnected.** The newest status event is an idle with a reason other than `requires_action`, and neither a `user.message` nor a `user.define_outcome` follows it. Assert a stop. Repeat with a `user.message` after the idle and assert that the client continues.

**Case 4: an event lacks `ProcessedAt`.** Assert that the search for waiting calls covers the whole history, disregards this event, and leaves its ID out of the handled set.

**Case 5: a result failed to send.** The tool ran, yet the history shows the call as waiting. The store holds the call's ID, written before the tool started, and its output, written before the send. Assert that the tool is not invoked and that the saved output is resent.

**Case 6: a crash during the tool run.** The store holds the ID and no output. Assert that the tool is not invoked and that an error result (`IsError = true`) says the outcome is unknown.

Cases 5 and 6 depend on the call store, which has to exist before reconnect support is added.